A platform engineer at a Claude Enterprise organization is trying to fetch the connectors that members have asked for. He has a suitable Admin API key and has retyped the URL three times, yet each call comes back `404`, as though the path were wrong.

The beta header is the next thing to check. List Connector Requests (`GET /v1/organizations/connector_requests`) is part of the Connectors API, which is in beta, and every request must include `anthropic-beta: ce-connectors-2026-09-16`. A request without that header returns `404`, exactly as if the endpoint did not exist, so the response gives no hint that a header is the cause.

```bash
curl https://api.anthropic.com/v1/organizations/connector_requests \
    -H 'anthropic-version: 2026-10-21' \
    -H 'anthropic-beta: ce-connectors-2026-09-16' \
    -H "Authorization: Bearer $ANTHROPIC_API_KEY"
```

The API serves Claude Enterprise organizations only; Claude Platform (Claude Console) organizations and organizations with HIPAA readiness enabled cannot use it.